# Operations on a single resource: stores, memories and versions compared

The beta Memory Stores API of Claude Managed Agents for Amazon Bedrock has two ways of expressing an operation on one item. Some operations use the item's own path and are told apart by HTTP method. Others add an action word to the end of the path and use POST.

**Operations chosen by method.** A memory store and a memory inside it support the same three methods.

| Operation | Method | Memory store | Memory |
|---|---|---|---|
| Retrieve | GET | `/anthropic/v1/memory_stores/{memory_store_id}` | `/anthropic/v1/memory_stores/{memory_store_id}/memories/{memory_id}` |
| Update | POST | same store path | same memory path |
| Delete | DELETE | same store path | same memory path |

In both columns, updating is done with POST. The memory's path is longer because it needs two identifiers, one for the store and one for the memory.

**Operations chosen by suffix.** Two actions have endpoints of their own, and each applies to a different kind of resource:

```
POST /anthropic/v1/memory_stores/{memory_store_id}/archive
POST /anthropic/v1/memory_stores/{memory_store_id}/memory_versions/{memory_version_id}/redact
```

The first archives a memory store. Its target is the store, and it is a different endpoint from the DELETE request that deletes a store. The second redacts a memory version, which is identified by `{memory_version_id}` within the store's `memory_versions` collection.

A POST can therefore mean different things depending on where the path ends. Ending at `{memory_store_id}` or `{memory_id}`, it updates that item; ending at `/archive` or `/redact`, it performs the named action.